In Anthropic's enterprise-search plugin, the search skill treats partial results, meaning a search in which some sources failed, as an edge case with its own response format. Claude is to present what the successful sources returned and add a note that names the unreachable sources and says the results come from the successful ones only:

```
[Results from successful sources]

Note: I couldn't reach [failed source(s)] during this search.
Results above are from [successful sources] only.
```